The owner of a small landscaping company sees glowing results in her ad dashboard, yet she isn't sure those results turned into signed jobs or money in the bank. She wonders which of her other tools could check the claim.

The ad-manager skill in Anthropic's Small Business plugin points to two kinds of source. HubSpot is listed as optional but high value: it provides leads by source and deals closed by source, which the skill calls "the truth check on platform claims." With it, she can see how many customers were actually tagged to an ad channel and how many closed.

QuickBooks, Shopify and Square are also optional. Their job in this skill is to show revenue actually collected in the period. None of the four is required.